A Claude Messages API request acts for a user or a service account, and that account must hold each permission the request needs. If one is missing, the remedy sits with an organization admin, who can assign a role containing it. The failed call to `POST /v1/messages` is recognizable by its 403 status and by the error code `permission_not_held` in the response body's `error.details.error_code` field.